**Q: My laptop has a shared AWS profile, my shell exports access keys, and production runs with a role. Which credentials does the Claude Platform on AWS client actually use?**

It follows the standard AWS precedence chain, in this order:

1. Explicit constructor arguments.
2. Environment variables: `AWS_ACCESS_KEY_ID`, `AWS_SECRET_ACCESS_KEY` and `AWS_SESSION_TOKEN`.
3. The shared profile.
4. An assumed role or instance metadata.

On your laptop, the exported keys outrank the shared profile, and credentials passed directly to the constructor would outrank both. In production, the role or instance metadata comes last, so it applies when none of the earlier sources provides credentials. If calls seem to run under an unexpected identity, walk the list from the top to find which source is supplying them.